Results from a Claude Cowork scheduled task can come back missing one website, or the run can pause until the person answers. For example, a weekly competitor research task might complete with one site left out. Both outcomes can happen when the site displays a CAPTCHA during the scheduled run.